# Latency Pressure or Latency Budget? Choosing for a Claude Agent Team

The Claude Cookbook's Python notebook on multi-agent latency offers two ways to make time matter to a lead Claude agent and the helpers it spawns. Both build on an elapsed-time line that all agents see. The notebook's default model is `claude-fable-5-1`, and neither technique has been fully tested on Claude Opus 5 and earlier models.

| Your situation | Choose |
|---|---|
| Sooner is simply better, and you have no number in mind | Latency pressure |
| You have a latency target and want the team to pace itself against it | Latency budget |

**Latency pressure** adds one sentence to the prompts saying that time matters, and there is nothing to tune. The authors report that in their experience answer quality changes little. The notebook does not measure that effect, so verify it on your own task.

**A latency budget** puts a second number on the clock line, as in `[elapsed 252s / 600s]`, with no added prompt text.

The notebook's `run_team` function selects the variant, which it calls an arm, through a keyword argument:

```python
# Pressure arm
result = await run_team(QUESTION, latency_pressure=True)

# Budget arm, here 60 seconds
result = await run_team(QUESTION, latency_budget_seconds=60)
```

Consider task length before choosing a budget, because budgets fit longer tasks better than brief ones. If the full task takes only a minute or two, half of that time leaves little room to do any of the work. In that case Claude (`claude-fable-5-1` by default in this notebook) may run past the budget rather than abandon the task.